No Model Context Protocol (MCP) working group or interest group meets the project's rules without sponsorship, and the same holds for the people who lead it (Leads, or Facilitators in an interest group). There are two ways to satisfy this. One Lead Maintainer is enough as a sponsor. Otherwise the minimum is two Core Maintainers, so a single Core Maintainer alone does not meet the requirement.